**`BetaManagedAgentsContentSHA256Precondition`**

`BetaManagedAgentsContentSHA256Precondition` is a precondition in the beta Memories API for Claude Managed Agents memory stores. It applies an update only if the memory's current content has the hash given in `content_sha256`. When the hashes differ, the request fails with HTTP status 409, and the caller should retrieve the memory and retry. There is one exception: if the memory already has exactly the requested `content` and `path`, the request succeeds even though the hashes differ.